A library-catalog assistant on Claude Sonnet 5.5 searches several branches through tools and jots short notes between searches. Its developer wants to control how those notes appear, adds a setting for that next to the no-reasoning mode, and the calls start failing.

The mode in use is `"between_tools"`, the `thinking` type with which Claude Sonnet 5.5 answers on the Claude API without thinking first. Like `"disabled"`, it has to be sent as `type` alone, so adding `display` returns a 400 `invalid_request_error` of the form `thinking.{type}.{field}: Extra inputs are not permitted`.

Removing `display` fixes the request, which must also stay at `high` effort or lower:

```json
{"type": "between_tools"}
```

The notes between tool calls are progress updates. They arrive as `thinking` blocks with summary text and go back unchanged with the rest of the turn.